**`sandbox.allowNewRepositories` (Claude Code, macOS)**

`sandbox.allowNewRepositories` is a Claude Code sandbox setting that arrived in version 2.1.346, released on December 11, 2026. It was added for macOS. With the setting on, commands that Claude Code runs inside the sandbox can clone git repositories, or create new ones, inside your project. To see whether an installation is at that version or later, run:

```
claude --version
```